Only the first shift's production reached the export overnight. A planner worries that the morning page will present it as a full day, and she is tired of confirming the same part-number spellings.

The morning-plant-pulse skill in Anthropic's Claude for Manufacturing plugin handles both through `pulse_model.json`, the file its Operations page is built from. Under `freshness`, a data gap becomes the first row of the page's banner. A day whose output from the MES (manufacturing execution system) has fewer shifts than most days counts as a gap, not a complete plant day. If `future_timestamps` flags a source, that source's dates are untrusted.

Under `normalizations`, each matched spelling has a `status`. Rules marked `approved` are used as they stand and never re-proposed. Everything else is "proposed, awaiting approval", and its rows are provisional.